Safety classifiers on the Claude API are checks that run on both requests and responses. When one of them declines a request, the API returns a refusal. A refusal has the form of a normal response, but it holds no answer or only part of one. The cutoff can come at either of two points: before the model has produced any output, or partway through the output. An app that receives a refusal needs to detect it, and it can usually get an answer by falling back to another model.